# Troubleshooting: rejected `web_search` / `web_fetch` settings in Claude Managed Agents

Settings for the Claude Managed Agents web tools are validated at two moments, and the symptom shows which check failed.

## Symptom: 400 `invalid_request_error` when saving

This response can come from creating or updating an agent, or from creating or updating a session with `tools` in the request. For a domain list problem, the message names the list and a zero-based index, as in `allowed_domains.0: IP addresses are not supported...`.

Check the shape of each `allowed_domains` or `blocked_domains` list first:

- Does it contain at least 1 and at most 64 domains?
- Is every domain between 1 and 255 characters?
- Is any domain repeated within the list?

If the lists are well formed, look for a provider-dependent cause, which is reported on the same calls:

- A listed domain is one that Anthropic's crawler may not access.
- `user_location.country` on `web_search` is unsupported. The message ends with `not a country the search provider supports`.
- `user_location.timezone` is not a valid IANA time zone.

## Symptom: `session.error`, then the session is `idle`

The configuration was accepted earlier but is no longer valid. A session checks the web tool settings again when it first initializes the tool. On finding an invalid setting it emits `session.error` and moves to `idle`. Waiting does not help, because the session does not retry.

Recovery takes three steps:

1. Update the session's tools with the corrected setting.
2. Make the same correction on the agent, so that sessions created later start with it.
3. Send a new `user.message` to the session.